**Partial output from an interrupted foreground subagent**

What Claude receives from a failed Claude Code subagent depends on what the subagent had produced. Suppose a foreground subagent has written some text when an overload, a rate limit, or a server error interrupts it: that text reaches Claude flagged as incomplete. Suppose instead it had only made tool calls: v2.1.199 gave back an empty partial result for that shape, while later versions report `Agent terminated early due to an API error`.